**Did these users really edit their memory, or was it the migration?**

*In the Compliance API Activity Feed, some older memory activities name a user as the actor, around the time of Anthropic's legacy memory migration. Can I trust the actor type?*

That depends on when the activity was recorded. On September 28, 2026, the Activity Feed began recording a `system_actor`, with `service` set to `memory-migration`, on memory activities from Anthropic's bulk migration off the legacy memory experience. Previously, those activities had a `user_actor` for the user who owns the memory.

Activities that had already been recorded were not relabeled. An older migration activity therefore still shows the memory's owner as a `user_actor`, and filtering on `memory-migration` finds only the ones recorded after the change.